Schema enforcement is evaluated against the fallback model too under server-side fallback, the Claude API beta that retries refusals on another model. The requested model may accept a schema that the API can't enforce on the fallback model. Examples include a keyword that isn't part of JSON Schema, or a request over that model's schema limits, which are stricter on Claude 5.5 and earlier models. No upfront rejection occurs. When the requested or a fallback model is later than Claude 5.5, the result can be a refusal with no further attempt, streaming or not.